**Suppliers who have not answered**

A supplier that stays silent has not turned the work down, and Anthropic's claude-for-manufacturing plugin does not record it as having declined. The supplier keeps its place in the bid comparison, where the buyer can read when the bid was due and how many days overdue it is. The supplier-bid contract requires the `supplier-quote-request` skill to label that row "no response".